**The verifier key set and old checkpoints**

The verifier key set of the Access Transparency transparency log (beta) continues to list earlier signing keys after a planned rotation. Because of this, a checkpoint that you archived under an earlier key still verifies. `axt-verify` needs a different flag in that case: when the key that signed the archived checkpoint has rotated out, pass the file with `--from-trusted` in place of `--from`.